**Work delegated while folding subagents into one loop**

Folding subagents into a main agent loop involves side jobs: building evals, tuning prompts, finding outdated instructions, profiling spend, writing skills and checking what skills cost. Six existing commands cover these jobs. Four are `/claude-api` commands (`/claude-api build-eval`, `/claude-api hillclimb`, `/claude-api prompt-audit` and `/claude-api cost-optimize`), and the other two are `/skill-creator` and `/skill-doctor`. The skill that relies on them is `single-agent-loop`, from Anthropic's single-agent-loop-kit repository, which delegates to a command only where that command does better than anything written in the skill's own step files.